What should a background worker do when a Claude Managed Agents session pauses on a tool call and there is no human to ask? Such pauses come with the `auto` permission policy, and the worker's event loop is responsible for answering them. Approving them all to keep the run moving is the wrong fix: never reply `allow` to every paused call. With nobody watching, the reply to send is `deny`.